**Pull request: let the bike-share assistant look up dock availability (Claude API, Python SDK)**

*What changes.* The assistant gains one client tool, meaning a function that we define and our application runs. We declare it with an `input_schema` in the Messages API request, and we execute it when Claude answers with a `tool_use` block.

```python
import anthropic

client = anthropic.Anthropic()
tools = [{
    "name": "get_bikes",
    "description": "Get the number of bikes currently docked at a station.",
    "input_schema": {
        "type": "object",
        "properties": {"station": {"type": "string", "description": "Station name"}},
        "required": ["station"],
    },
}]
choice = {"type": "auto", "disable_parallel_tool_use": True}
messages = [{"role": "user", "content": "Any bikes at Harbor Square?"}]

first = client.messages.create(model="claude-opus-5-6", max_tokens=1024,
                               tools=tools, tool_choice=choice, messages=messages)
call = next(b for b in first.content if b.type == "tool_use")
count = "7 bikes"  # placeholder for the real lookup
messages += [
    {"role": "assistant", "content": first.content},
    {"role": "user", "content": [
        {"type": "tool_result", "tool_use_id": call.id, "content": count}]},
]
second = client.messages.create(model="claude-opus-5-6", max_tokens=1024,
                                tools=tools, tool_choice=choice, messages=messages)
print(next(b for b in second.content if b.type == "text").text)
```

*Please review the description closely.* Claude weighs a tool's description against the user's request to determine when to call it, so that sentence is functional. It follows the style of Anthropic's `get_weather` example, "Get the current weather for a given location."

*Flow.* The script calls `client.messages.create`, picks out the `"tool_use"` block, runs the lookup, extends `messages` with the assistant content and the `tool_result`, calls again with identical tools, and prints the `"text"` block.

*Why `disable_parallel_tool_use` is set.* The code reads a single `tool_use` block, so it asks for at most one tool call in each turn. The flag is nested inside `tool_choice`, and both requests share the same `choice` object, mirroring the `get_weather` example, which also sets it twice.